**`./setup.sh --restart` in Agent Battle**

`./setup.sh --restart` is the fix that the decision tree of Agent Battle's `cwc-fix` command (anthropics/cwc-workshops) gives for three process failures. No `java` process means the server died. No `node bot.js` process means the Minecraft bot died, often from a heap out-of-memory error after long runs or from being kicked by the server. An unreachable bot state while the process is still alive means the bot hung, and it has to be killed and restarted.

```bash
./setup.sh --restart
```